A general AWS hardening checklist sits on the desk of a developer at a beekeeping-supply shop, whose hive-advice assistant runs on Claude Platform on AWS. It suggests pinning each key to a calling account and to the office network's addresses, and he is about to apply both tips to the assistant's new key.

Neither tip belongs in a policy for a customer-managed encryption key (CMEK), the AWS KMS key that gets attached to a workspace. An `aws:SourceAccount` condition should be left out, because Anthropic's calls to the key send a source ARN only. IP-based restrictions should be left out as well.

The account limit he wants is already there. The `aws:SourceArn` condition, kept on both statements for `aws-external-anthropic.amazonaws.com`, confines access to workspaces in his organization's AWS account:

```json
"ArnLike": {
  "aws:SourceArn": "arn:aws:aws-external-anthropic:*:<AWS_ACCOUNT_ID>:workspace/*"
}
```